A team that already registers end customers on the direct Claude API can reuse its JSON body and its `anthropic-version: 2026-10-21` header when working through a Google Cloud project. The address differs: `/v1/user_profiles` is appended after a project-scoped prefix that ends in `claudeOrganization/invoke`. In full, the POST goes to `https://claude.googleapis.com/v1/projects/$ANTHROPIC_GOOGLE_CLOUD_PROJECT/locations/global/claudeOrganization/invoke/v1/user_profiles`, the URL of the beta Create User Profile endpoint on Google Cloud (Anthropic managed).